# Code review: a shell script that looks up the current organization

**Submitted change.** The script calls Get Current Organization, a beta endpoint of the Claude API, to print the organization associated with its API key.

```bash
curl https://api.anthropic.com/v1/organizations/me \
    -H 'anthropic-version: 2026-10-21' \
    -H 'Authorization: Bearer $ANTHROPIC_API_KEY'
```

The author asked two questions: whether `me` should be swapped for the organization's ID, and whether the version header has to be there.

**On the path.** Leave `me` as it is. `GET /v1/organizations/me` uses that word literally, and it stands for the organization associated with the authenticated key. The script needs no organization ID as input.

**On `anthropic-version`.** For this endpoint the header is an optional string. The Claude API reference example does send it, with the value `2026-10-21`, and the submitted line matches that example, so I would keep it.

**On authentication (must fix).** Passing the key as a bearer token in the `Authorization` header is the same approach that the reference example takes. The quoting is wrong, however. A shell does not expand variables inside single quotes, so the header would contain the text `$ANTHROPIC_API_KEY` in place of the key. Use double quotes around this header.

**Corrected version:**

```bash
curl https://api.anthropic.com/v1/organizations/me \
    -H 'anthropic-version: 2026-10-21' \
    -H "Authorization: Bearer $ANTHROPIC_API_KEY"
```

Single quotes remain fine for the version header, which contains no variable.